"Open the ./main.py file and write out a function to calculate pi to the 5th digit. Then create a ./test.py file to test your implementation." That prompt, from the Claude Academy course "Building with the Claude API", needs a read, a rewrite and a new file. Claude handles it by chaining three operations: viewing main.py, replacing what is in it with the pi calculation code, and creating test.py containing unit tests. All three go through the text editor tool, which the application implements.